Marta runs a small bakery and dreads setting up new software, because it usually means answering questions that her own website already answers. She installs Anthropic's Small Business plugin, from the anthropics/knowledge-work-plugins repository, and wonders whether letting Claude read her site will make setup longer.

It is meant to save her questions instead. The plugin's onboarding skill, smb-onboard, has a reference file on website research that Claude is told to read before fetching an owner's site. The file sets the goal plainly: use the site to replace interview questions it already answers, not to add a research phase on top of the interview. Whatever Marta's pages already cover is something she should not have to explain again, and onboarding should still finish in 15–20 minutes.